# Troubleshooting: Claude's built-in browser won't open

**Symptom.** A user in a Claude Team or Enterprise organization can't open the built-in browser, the browser that is part of Claude Desktop, and Claude can't open it either.

**Cause 1: the desktop app is closed or offline.** The built-in browser works in Claude Desktop on macOS, Windows, and Linux (beta), and the app needs to be open and online. A user on web or mobile can use it only when the desktop app is online, so have the user start Claude Desktop and check its connection.

**Cause 2: the organization turned it off.** With **Built-in browser** off in **Organization settings > Capabilities**, neither users nor Claude can open it. Two observations are consistent with this cause. Claude in Chrome, the extension, keeps working, because this setting doesn't affect it. And on the latest desktop app, the browser in Claude Code opens only local development servers.

**Cause 3: it was never on.** The default is on for Team plans, and on for Enterprise plans unless the organization has turned it off. The exception is an organization that has enabled HIPAA, where the built-in browser stays off until an owner turns it on in **Organization settings > Capabilities**. The support article "Unified Claude coverage for HIPAA customers" shows whether a given configuration includes it.

**Cause 4: a managed setting restricts it.** The organization setting is not the only control. Two Claude Code managed settings can also restrict the built-in browser or turn it off. If **Built-in browser** is on and the desktop app is online, review the organization's Claude Code managed settings.